Because learning how work is done and designing the agent for it sharpen one another, Anthropic's forward deployed engineers do both at the same time once a use case has been prioritized. They discover the use case (Step 02), then design the agent architecture (Step 03), the agent platform (Step 04), and the acceptance criteria (Step 05). Together these four steps make up Phase 2, Discover and design, of their playbook for taking an agent from idea to production.